A facilities planner has three revisions of the shop drawing in a folder and wants to know which one the morning report's map was built from. The floor layout in Anthropic's claude-for-manufacturing plugin has a `Drawing` header line for provenance only. It records the file name, the first 12 characters of the file's sha256, the date received, machines read, unlabeled shapes, and whether the legend was used (yes or no). The drawing itself is never stored.

```
- **Drawing:** fairview-floor-plan.png, sha256 18c963f688f7, received 2026-11-10, 7 machines read, 1 unlabeled shape, legend used no
- **Aspect:** 1.60
```

The `Aspect` line beneath it is the drawing's width divided by its height. The schematic that `daily-production-report` draws keeps that ratio at any width.